**Design note: telemetry and CI runners under Claude Code in-app sign-in**

*Context.* The organization manages Claude Code from the Enterprise Admin Console, runs an OpenTelemetry collector, and plans to use in-app Workforce Identity or Entra ID sign-in, in which Claude Code signs each developer in to Google Cloud or Microsoft Foundry. The collector behavior below starts with Claude Code 2.1.345.

*Developer identity.* Claude Code reports the developer in `enduser.id`. Unless **End-user attribution** is off, the value depends on the situation:

| Situation | `enduser.id` holds |
| - | - |
| In-app sign-in, token names the developer | The name from the in-app sign-in |
| In-app sign-in, token doesn't name the developer | The Claude account's email address |
| Developer uses their own cloud credentials | The Claude account's email address |

Claude Code sets the value when it starts. After a developer's first `/login`, the name appears from the next start, so one person can show up under an email address first and a sign-in name later.

*Collector token.* When **Collector authentication** is set to **Reuse the inference credential**, Claude Code sends the collector the developer's Google Cloud or Azure access token. No token arrives while developers use their own credentials. Review this setting before rollout, because the move to in-app sign-in is what makes tokens start reaching the collector.

*CI runners.* Some computers must keep their own credentials, and a CI runner is the typical case. For such a computer, set the credential in managed settings, and make those managed settings name the organization as well. If the organization's ID is missing from them, the computer ignores the console completely.